# Three Zoom API requests compared

The quick start in `build-zoom-rest-api-app`, the REST API reference skill of the partner-built Zoom plugin in Anthropic's knowledge-work-plugins repository, shows three requests. They differ in host, method and authorization scheme.

| | Get a token | Create a meeting | List users |
|---|---|---|---|
| Method | POST | POST | GET |
| Host | `zoom.us` | `api.zoom.us` | `api.zoom.us` |
| Path | `/oauth/token` | `/v2/users/HOST_USER_ID/meetings` | `/v2/users` |
| Authorization | `Basic` | `Bearer` | `Bearer` |
| Content type | `application/x-www-form-urlencoded` | `application/json` | none shown |

The token request uses Server-to-Server (S2S) OAuth. It goes to `https://zoom.us/oauth/token` and is the only one of the three that authenticates with client credentials: its `Authorization: Basic` header carries `CLIENT_ID:CLIENT_SECRET` encoded in base64. Its body is `grant_type=account_credentials&account_id=ACCOUNT_ID`.

Creating a meeting means posting JSON to `https://api.zoom.us/v2/users/HOST_USER_ID/meetings` with the header `Authorization: Bearer ACCESS_TOKEN`. This is the one request whose path names a user. Under S2S OAuth that user must be given as an explicit host user ID or email, and the `me` keyword must not be used.

Listing users is the simplest of the three. The skill presents it as listing users with pagination, and the example sends no body. Its options travel in the query string, where `page_size` is 300 and `status` is `active`:

```bash
curl "https://api.zoom.us/v2/users?page_size=300&status=active" \
  -H "Authorization: Bearer ACCESS_TOKEN"
```